Before each experiment, a technician named Hana recalculates reagent volumes on scrap paper for however many samples she has that day, padding each one a little. She'd like Claude to do the scaling, but she won't pipette numbers she can't check.

A Claude skill, written instructions that Claude opens when a job matches them, fits this well. Claude Academy's AI Fluency for Scientists (beta) course gives it as the "bench sheet" example: given a protocol and the number of samples, give the volume of each reagent with 10% extra, and show the arithmetic.

The skill is well scoped because Hana needs it before every experiment and an AI can read a protocol and scale it. Because the arithmetic is laid out, she can check each line before she starts at the bench.